**Q: My wifi drops out now and then. How long does Claude Code's Remote Control keep trying? And will resuming a conversation in a second terminal steal it from the first?**

Claude Code 2.1.232 (August 13, 2026) addressed both worries. After a network blip, Remote Control began to keep reconnecting for about 30 minutes, and it stopped dropping after a few blips spread across an hour.

As for the second terminal, resuming a conversation stopped silently taking Remote Control away from another Claude Code on the same machine that still has it. Moving it became a deliberate step: run `/remote-control` there to move it.